Windsor Finance is the name of the connector bundled with Windsor.ai for Finance, the Claude plugin from Windsor.ai for reporting on payments, subscriptions and accounting. The plugin's marketplace listing states that this connector connects to `mcp.windsor.ai`, and it appears first among the plugin's included components.